**Our firm colors its models its own way. I assume the audit-xls skill requires blue inputs and black formulas and will mark us down?**

That assumption is mistaken. The structural review in the audit-xls skill (earnings-reviewer plugin, anthropics/financial-services) names blue=input, black=formula, green=link as a convention, but it accepts whatever scheme the model uses and asks whether that scheme is applied consistently. This review runs only at model scope, the whole-workbook audit. It also asks whether inputs are clearly separated from calculations and whether the tabs follow a logical order, namely Assumptions → IS → BS → CF → Valuation (income statement, balance sheet and cash flow in the middle). Two further consistency checks remain: date headers should match across all tabs, and units should be consistent among thousands, millions and actuals.